A vice president at an investment bank glances at a draft company profile and says the top looks amateurish: every detail is stacked down the left edge while the right half of the page sits empty.

The tear-sheet skill in the S&P Global plugin, in Anthropic's anthropics/financial-services GitHub repository, rules that layout out. It specifies a full-width navy (#1F3864) banner with the company name in white. Below it sits a borderless, unshaded two-column table, each column 50% wide. Company identifiers go left: ticker, HQ, founded, employees, sector. Financial identifiers go right: market cap, EV (enterprise value), stock price, shares outstanding. Each field is a bold label and a regular-weight value on one line, as in "**Market Cap** $124.7B".

The exact fields vary by audience. The skill calls the two-column spread the single most important visual signal distinguishing a professional tear sheet from a default document.